**Getting a terminal session on your laptop into coordinated work**

Tomás has spent an afternoon refactoring firmware tooling with Claude Code in his laptop's terminal. He wants Claude to carry on from that session as part of a larger effort.

A session on his own machine gets the **Continue in project** option of Claude Code Projects (public beta; a project is one conversation where Claude coordinates parallel threads) once it is connected through Remote Control. With **Require trusted devices** off for his account, he runs this in the session:

```
/remote-control
```

Next, in a browser at claude.ai/code, he finds the session's row in the sidebar, opens its menu, and picks from **Move > Continue in project**.

From a project, Claude can't read the transcript of a session that connected while **Require trusted devices** was on. Such a session has to be disconnected and connected again first. Team and Enterprise plans don't show **Continue in project**.